**Does Cowork open websites in a separate window I have to watch?**

No. Claude Cowork has a browser built into the Claude Desktop app, and it appears inside the app. Whenever a Cowork task involves a website, this built-in browser opens in the side panel right next to the task. There Claude opens sites, reads pages, clicks, types and fills in forms while you watch, so you never have to switch windows to follow along. If you click a link in the task transcript, it opens in that same side panel as well.